**Claude Code v2.1.295 and v2.1.296: MCP description limits**

Claude Code v2.1.296 and v2.1.295 mark two changes to how Model Context Protocol (MCP) text is cut. Before v2.1.296, the shorter limit on server instructions and tool descriptions was 2,048 characters, and its default is now 4,096. Before v2.1.295, that shorter limit covered every tool description, even one that Claude loaded through tool search, the feature that defers tool definitions until needed.